Transcripts under Enterprise Frontier Safeguards (EFS), for a customer who holds their own bucket on Claude Platform, omit four things that belong to the company serving that customer:

* the system prompt
* tool definitions
* MCP server definitions
* output schemas

The serving company should let the customer know about these omissions as part of setting up the linked workspace.